**One reply message for a batch of command results**

How many messages should go back to Claude after an application has executed two shell commands from the same response? One. Both `tool_result` blocks belong in a single `user` message. Before that, the application runs the commands in sequence, the first and then the second, inside the same bash session. This is the handling that the Claude API bash tool (`bash_20250124`) calls for whenever Claude returns more than one `tool_use` block in a response.